**Reading guide for an agent wrapper headed to `anthropic` Python SDK 1.x**

Suppose you inherit a Python package that wraps the Claude API for an internal agent. It builds clients, runs tools and makes a few low-level requests. Before moving it from `anthropic` 0.x to 1.x, read it with four questions in mind.

**How are clients constructed?** Note every `AnthropicBedrock(` and `AsyncAnthropicBedrock(` call. A Bedrock client may be leaning on the old region fallback, which puts each construction up for review.

**What do the header maps contain?** Check `default_headers`, `extra_headers` and `ANTHROPIC_CUSTOM_HEADERS`. This map shows both problems worth catching, a header repeated in another casing and a `bytes` value:

```python
headers = {
    "X-Team": "search",
    "x-team": "search",   # same header, different casing
    "X-Build": b"1042",   # bytes value
}
```

**Does the tool runner compact on the client?** The string `compaction_control` identifies client-side tool-runner compaction. Wherever it occurs, record the line as something to review for 1.x.

**Where does the wrapper drop to low-level code?** Two patterns qualify. The first is raw bytes supplied as `body=` to `client.get`, `post`, `put`, `patch` or `delete`, whether from a `b"..."` literal, a bytes variable or an `.encode()` call:

```python
client.post(..., body=payload.encode())
```

The second is an `isinstance(` test against `Stream` or `AsyncStream` that is meant to recognize a message stream. A check against an unrelated class that merely shares the name `Stream` is left unchanged.